**Q: How does `/draft` in the legal-clinic plugin know which kinds of documents my students write? And what if one of them asks for something unusual?**

It learns the list from the professor. Part 5 of the `cold-start-interview` skill, the setup interview for the legal-clinic plugin in anthropics/claude-for-legal, covers practice-area templates and is budgeted at 1-2 minutes. For each practice area the clinic handles, the professor is asked for the 3-5 documents students draft most often. Every listed document becomes a template that `/draft`, the plugin's drafting command, can start from. A document that was not listed falls back to a generic first pass. If the professor already has templates, the skill instructs Claude to ingest them; if not, it notes which templates need to be built.